Lucas inherited a server for the Model Context Protocol (MCP) that answers requests for missing documents with `-32002`. A reviewer flagged the number as outdated, yet the previous maintainer insists that he followed the rules exactly.

Both can be right. When MCP proposal SEP-2164 was created on 2026-01-28, the MCP specification did recommend `-32002` as the error code for resource not found. SEP-2164, now Final, replaced that recommendation with `-32602`, the JSON-RPC code named Invalid Params, in order to bring the specification in line with the JSON-RPC standard.

So the inherited code matches the earlier recommendation, and the reviewer has the accepted design in mind. Lucas should change the missing-resource error to `-32602`. The SEP only preserves the design as accepted, so he verifies the requirement in the current MCP specification and its changelog.